**Q: Okay, SDK's installed, my key's in the environment, and I'm staring at an empty file. What does a request to Claude look like in TypeScript?**

A basic request in the Claude API TypeScript SDK is one awaited call to `client.messages.create`. This example sets three fields: `model` picks the model (here `claude-opus-5-6`), `max_tokens` is set to 16000, and `messages` is an array of turns, each with a `role` and `content`.

```typescript
import Anthropic from "@anthropic-ai/sdk";

const client = new Anthropic();

const response = await client.messages.create({
  model: "claude-opus-5-6",
  max_tokens: 16000,
  messages: [{ role: "user", content: "What is the capital of France?" }],
});
```

The answer arrives in `response.content`, which is an array of content blocks. Check that a block's `type` is `"text"` before reading its `text`.